**Same tool list on every Claude API request. Do I need a cache marker on each tool, or is there a shortcut?**

One marker is enough. Prompt caching works on a prefix, so you put `cache_control` on the last tool in the `tools` array, and everything from the first tool through that marked breakpoint is cached. The field sits next to the tool's `name`, `description` and `input_schema`, not inside the schema:

```json
{
  "tools": [
    {
      "name": "search_books",
      "description": "Search the catalog by title",
      "input_schema": {
        "type": "object",
        "properties": { "title": { "type": "string" } },
        "required": ["title"]
      }
    },
    {
      "name": "check_stock",
      "description": "Check stock for an ISBN",
      "input_schema": {
        "type": "object",
        "properties": { "isbn": { "type": "string" } },
        "required": ["isbn"]
      },
      "cache_control": { "type": "ephemeral" }
    }
  ]
}
```

Here both `search_books` and `check_stock` fall inside the cached tool-definitions prefix.